Vehicles, devices, faults and compliance are the subjects of seven tool names in a Claude marketplace listing that covers monitoring a fleet in MyGeotab. Two names mention emissions, `EmissionEnrollDevices` and `GetEmissionComplianceDeadline`, and one mentions faults, `DismissFaults`. The remaining four are `DecodeVins`, `GetHosRuleSets`, `GetDevicesInformation` and `GetPostedRoadSpeedsForDevice`. They are part of the 24-tool list of the MyGeotab MCP plugin.